The Sales plugin for Claude can take actions as well as analyze. Its marketplace listing states that it "Updates records, drafts or sends email, posts to chat and books meetings when you ask." The closing condition applies to all four kinds of action: the plugin performs them at the user's request. For email, it can either prepare a draft or send the message.